**A Desktop feature that is absent inside a WSL 2 distribution**

When a Claude Code Desktop session on Windows executes inside a WSL 2 distribution, some Desktop features are limited or unavailable. A few depend on the session: the integrated terminal or connectors may be lacking, and the file pane may be view-only. One feature carries no such "may" and is simply unavailable in every WSL session, and that feature is plugins.